**Q: After compaction I budget context by counting tokens. With async tools in play, what goes into the number Claude's token counting returns?**

Token counting is supported with async tools and follows the same rules as a Messages request. Three async-related items are part of the total:

- The wait tool, which Claude calls to wait on a running call.
- The text that the API adds to results.
- Any call that Claude still receives after a compaction summary.

The third item matters for your case, because a summary doesn't necessarily remove every earlier call from what Claude receives. A local estimate based only on the text you wrote would miss the text that the API adds.